**Once I have a memory store's ID, what can I do with the store itself, as opposed to the memories inside it?**

Three operations share the path `/v1/memory_stores/{memory_store_id}` in Claude Managed Agents (beta), and the HTTP method picks which one runs:

```http
GET    /v1/memory_stores/{memory_store_id}
POST   /v1/memory_stores/{memory_store_id}
DELETE /v1/memory_stores/{memory_store_id}
```

`GET` is GetMemoryStore and returns the store's details. `POST` is UpdateMemoryStore, so edits go through `POST` on the ID path. `DELETE` is DeleteMemoryStore. A memory store is the workspace-scoped container that persists across sessions, while the documents in it have separate endpoints under `/memories`. Archiving is also separate, at the `/archive` subpath, and has no undo. All of these need the `agent-memory-2026-07-22` beta header.